When a plant finds bad parts, it needs a written record covering the measured finding, the exact requirement broken (with its document and locator), the count of suspect parts along with the reason a narrower count would not do, and the physical whereabouts of each part across all five locations. That record is a nonconformance report, or NCR. In Claude for Manufacturing, an Anthropic plugin kept in the anthropics/claude-plugins-official repository on GitHub, the skill that produces it is `ncr-writeup`.